A rejoin link that brings up the browser while the Android app stays closed signals a deep-link host or scheme mismatch, according to the Zoom plugin for Claude. Its troubleshooting guide for the Zoom Contact Center Android SDK files this under "Rejoin Link Opens Browser But Not App". The correction is made in the app's Android manifest, whose intent filters are to be brought into line with the generated rejoin URL format.